**Q: A code reviewer flagged my Claude API handler because it `break`s out as soon as it sees a tool request in the reply. Is that really a bug?**

It is if you want to support parallel calls. Claude asks for a tool by putting a `tool_use` block in `response.content`, and one response isn't limited to one such block. When a model like `claude-opus-5-6` has several calls that don't depend on each other, it might return them side by side. Walk the entire content list, execute each block of type `"tool_use"`, and deliver every result together in a single user message. In Python, with `run_tool` as your own function that executes a tool:

```python
tool_results = []
for block in response.content:
    if block.type == "tool_use":
        result = run_tool(block.name, block.input)
        tool_results.append({
            "type": "tool_result",
            "tool_use_id": block.id,
            "content": json.dumps(result),
        })

messages.append({"role": "assistant", "content": response.content})
messages.append({"role": "user", "content": tool_results})
```